Prompt caching, the Claude API feature that lets follow-up requests read repeated content from a cache, is particularly valuable for three kinds of content. The first is large system prompts, such as a 6K token coding assistant prompt. The second is complex tool schemas, such as detailed definitions for several tools. The third is repeated message content. In each case the content has to be identical across requests for caching to help.